The act of marking a customer for Enterprise Frontier Safeguards (EFS) tells Anthropic two things on the platform's behalf. One is that the platform established the customer's eligibility in the way that the EFS terms require. The other is that the platform holds the required records. Anthropic might audit those records, so the mark on a user profile is a representation that the platform should be able to support.